A construction-scheduling company uses its own encryption keys with Claude and learns about key trouble only when customers complain. The team wants Anthropic to call its pager service when a key fails and when it works again.

An organization webhook endpoint, in beta on the Claude API, does this. In the Python SDK, with an Admin API key in `ANTHROPIC_API_KEY`:

```python
import anthropic

client = anthropic.Anthropic()

endpoint = client.beta.organization.webhooks.create(
    url="https://example.com/anthropic-webhooks",
    name="Key alerts",
    enabled_events=["external_key.failed", "external_key.recovered"],
)

print(endpoint.id)
```

The `enabled_events` list chooses which event types arrive. The response contains the new endpoint plus its `signing_secret`, which the receiver uses to verify deliveries, so store it securely.

Two other types, `user_profile.enforcement_action_opened` and `user_profile.enforcement_action_resolved`, can also be registered, but Anthropic doesn't send them.